An onboarding timeline at an auction-house cataloging vendor has stalled because one auction house hasn't created an encryption key yet. The developer assumes the storage setup can't finish without it.

It can. When a customer holds its own bucket under Enterprise Frontier Safeguards (EFS), a beta feature of Claude Platform, registering the customer's own encryption key is optional. The vendor connects the bucket and creates the linked workspace, and it includes a key only if one was registered.

Two limits apply if the auction house does want a key. The customer's key is a different thing from the bucket's key. It also covers only data written after the key takes effect, so anything written earlier isn't protected by it. Registering the key requires the vendor's organization to have access to customer-managed keys.